**Disconnecting a Google Cloud identity from Claude Tag**

*Q: How do I cut Claude off from a Google Cloud identity, and does it take effect instantly?*

On the **Federated agent access** page under **Claude Tag** in the admin settings, find the identity's row in the **Cloud roles** table, click **Remove**, and then click **Remove role** in the confirmation. Claude stops using the identity within about a minute, in existing threads as well as new ones, and the connection is removed from its access bundle.

One thing outlasts the removal: a Google credential from an earlier token exchange stays valid with Google until it expires. The removal also leaves your Google configuration in place, so to end the trust on that side, delete the workload identity provider or remove the IAM bindings.